A regatta-briefing app for sailing clubs ends every prompt to Claude Opus 4.6 with "please think very, very carefully." Its developer wonders whether a proper control exists for this.

The control is the effort parameter, which Claude Opus 4.6 supports. Effort steers adaptive thinking, the mode in which the model decides how much to think. On the Claude API the default for Claude Opus 4.6 is `high`, so requests that never mention effort already run at that level.

If the developer later tries another Claude model, Anthropic's model comparison tables show whether the parameter is available there. A value in the "Default effort" column, such as `medium` for Claude Opus 5.6, means the model supports effort. A model listed without a value does not support the parameter.